The design-space-explore skill of Claude for Manufacturing explains its purpose by contrast with manual work. According to the skill, modeling one design at a time by hand means an engineering team evaluates three to five options and picks the best of a small set. The skill instead generates many variants at once, and it does so directly in the CAD tool the engineer already has open, which is Autodesk Fusion.